**How much have I spent, when I have no cap?**

Deshawn's company routes Claude Code through a Claude apps gateway, the service its admins run to handle sign-in and spend limits. He has no spend limit assigned, yet his manager asks for a rough weekly number, so he has been messaging an admin every Friday.

He can look it up himself with the `/usage` command in Claude Code. Version 2.1.319 (November 6, 2026) added three figures there for developers behind a Claude apps gateway who have no spend limit: spend for today, for this week and for this month.

```
/usage
```

One condition sits outside Deshawn's laptop. The gateway itself has to run version 2.1.319 or later. If the figures are missing on an up-to-date Claude Code, the gateway's version is the thing to raise with his admin.